**Q: First time touching the Zoom Windows Meeting SDK. What do I actually have to write to make a fake camera that feeds my own video?**

You write a C++ class that implements `IZoomSDKVideoSource`, the SDK's virtual camera interface. In the send-raw-data example from the Zoom plugin in anthropics/knowledge-work-plugins, the class begins like this:

```cpp
#include <rawdata/rawdata_video_source_helper_interface.h>

class ZoomSDKVideoSource : public IZoomSDKVideoSource {
```

Inside it, you override five callbacks, which are methods that the SDK calls on your object: `onInitialize`, `onPropertyChange`, `onStartSend`, `onStopSend` and `onUninitialized`. The example uses them, in that order, to store the sender that sends frames, print the SDK's suggested resolution and frame rate, begin sending frames, stop sending, and clear the stored sender.